Shoppers on a used synthesizer marketplace ask about rare models. When the listings index has no match, or times out, the developer's lookup function throws an exception and the shopper sees a dead chat.

The function is a custom tool on the Claude Messages API, and it normally returns `search_result` blocks, which are citable passages with a source and a title. On a failed or empty search, it should return a plain text block describing the outcome instead of raising an error:

```json
{
  "type": "tool_result",
  "tool_use_id": "toolu_01A09q90qw90lq917835lq9",
  "content": [{ "type": "text", "text": "No results found." }]
}
```

Claude, whether `claude-opus-5-6` or another model, then explains the empty result to the shopper, and the conversation continues. This text block is valid because the array holds no `search_result` blocks. Placing the same text block beside search results in one `tool_result` would return a validation error.